`github_access` is an optional array of objects on the Compliance API activity `ccr_agent_proxy_profile_created`, which records a new Claude Code agent proxy profile (a named, reusable bundle of access policy). The array describes the GitHub repository access that the profile grants. It has one entry per GitHub App installation, and each entry's numeric `github_installation_id` says which installation the access applies to. For a profile that grants no GitHub access, the array is empty.